Being a Global Administrator or Application Administrator in Microsoft Entra covers only half of the permissions needed to connect Entra to Claude. The other half depends on the type of Claude account: Team and Enterprise plans need the Owner or Primary Owner role, while Console organizations need the Admin role. Together, these two sets of roles are the access prerequisites for configuring Claude single sign-on (SSO) with Microsoft Entra ID.